**Can an admin correct a teammate's name in Claude?**

*I manage our Claude Enterprise plan. A colleague's name has a typo in it, and I assumed I could just edit it for her from the admin side. I can't find the option.*

You can't find it because it doesn't exist. On Claude Team and Enterprise plans, it's not possible to change another member's name on their behalf. Each user edits their own name.

Send your colleague these steps: log in to her Claude account, open Settings > General, correct the "Full name" field, and click "Save changes." The fix has to come from her own account.